Worksheets from a school copier arrive as A4 scans of 1075×1520 pixels, and a grading app wants Claude's answer boxes to line up with them. Both sides are under 1,568 px, yet the scan costs 39 × 55 = 2,145 visual tokens (28×28 patches). That exceeds the standard tier's 1,568-token budget, so a standard-tier model resizes it. Anthropic's reference Python helper gives the target size, and Pillow applies it:

```python
import math

def resized_size(width, height, max_edge=1568, max_tokens=1568):
    def fits(w, h):
        return (
            math.ceil(w / 28) * 28 <= max_edge
            and math.ceil(h / 28) * 28 <= max_edge
            and math.ceil(w / 28) * math.ceil(h / 28) <= max_tokens
        )

    if fits(width, height):
        return (width, height)
    if height > width:
        resized_h, resized_w = resized_size(height, width, max_edge, max_tokens)
        return (resized_w, resized_h)
    aspect_ratio = width / height
    lo, hi = 1, width
    while lo + 1 < hi:
        mid = (lo + hi) // 2
        if fits(mid, max(round(mid / aspect_ratio), 1)):
            lo = mid
        else:
            hi = mid
    return (lo, max(round(lo / aspect_ratio), 1))

print(resized_size(1075, 1520))  # (924, 1307)

# With a Pillow image:
# image.resize(resized_size(*image.size))
```

Send the 924×1307 copy and draw Claude's boxes on it. A high-resolution-tier model (`max_edge=2576`, `max_tokens=4784`) accepts the original scan without resizing.